**Our backend uses a custom Agent Skill that I created via `/v1/skills`. The support team wants it in claude.ai too. Is there a toggle to mirror it?**

Custom Skills do not sync across surfaces, so someone has to upload it a second time. A Skill uploaded through the Claude API is not available on claude.ai, and the reverse holds as well: a claude.ai upload must be separately uploaded to the API. On claude.ai, custom Skills are uploaded as zip files, on Pro, Max, Ultra, Team and Enterprise plans with code execution enabled.

Your existing API copy has its own sharing rule. On the Claude API, uploaded Skills are workspace-wide, meaning all members of that workspace can access them. Plan to manage the two uploads separately.